Before announcing a large win for a new Claude API configuration, rule out bookkeeping. A total reported where an average belongs, or results counted per repeated run instead of per case, can produce a jump that never happened. Open the eval's raw rows, take each case's `grade` value and work out the figure independently of any summary field. This step is the check that the headline recomputes from raw rows.